**`asyncio.TaskGroup` doesn't exist on our Python 3.10 box. Is that why the Claude Managed Agents session tool runner pattern won't work, and what is the full pattern?**

Yes, `asyncio.TaskGroup` needs Python 3.11 or later. The pattern starts the runner as a task, awaits your own event loop, then cancels the task:

```python
import asyncio
from anthropic import AsyncAnthropic, beta_async_tool

@beta_async_tool
async def run_tests(test_path: str) -> str:
    return "All 42 tests passed."

async def main() -> None:
    client = AsyncAnthropic()
    runner = client.beta.sessions.events.tool_runner(session.id, tools=[run_tests], max_idle=None)
    async with asyncio.TaskGroup() as group:
        running = group.create_task(runner.until_done())
        await follow_session(client)
        running.cancel()

asyncio.run(main())
```

`follow_session` is not an SDK function. You write it: it sends the `user.message`, answers paused calls and reconnects until the turn is over. Install the latest SDK, because older runners can execute denied calls.